`~/.claude.json` and `~/.claude/settings.json` have similar names but are two different Claude Code files. The first, `~/.claude.json`, holds app state and UI toggles. The second, `~/.claude/settings.json`, is where `permissions`, `hooks`, and `env` belong. Claude Code ignores global permissions or hooks that were added to `~/.claude.json`, so move any such entries into `~/.claude/settings.json`.